To make the verified artifact and the running artifact one and the same, hand the agent's specification to a deterministic kernel and keep compilation and proof outside the LLM (large language model). Under this approach the agent emits specs instead of code for control logic, and proof carrying for arbitrary code. The advice is one of the best practices from the Datadog team in Anthropic's July 2026 article on Temper, Datadog's own kernel of this kind.